**Getting a project's most recent sessions in TypeScript**

Fetching the 10 most recent sessions of a project takes one call in the TypeScript Agent SDK, with no sorting code of your own. Results arrive newest first, because `listSessions()` orders them by the `lastModified` timestamp from highest to lowest. Supply the project path as `dir` and the count as `limit`, and index 0 of the result holds the newest session.

```typescript
import { listSessions } from "@anthropic-ai/claude-agent-sdk";

const sessions = await listSessions({ dir: "/path/to/project", limit: 10 });
const newest = sessions[0];
```